**My agent on Claude Sonnet 5 reasons at great length about a big refactor, then the actual answer stops mid-sentence. Bug?**

Check the response's stop reason. If you see `stop_reason: "max_tokens"` on a reply that is almost all thinking with a truncated answer, the output budget was too tight. On long tasks, adaptive thinking in Claude Sonnet 5 can take a large share of `max_tokens`, which limits thinking and response text together.

Either of two changes resolves it: raise `max_tokens`, or lower the effort parameter (the control for intelligence versus token spend) to `medium`. To avoid a repeat, whenever Claude Sonnet 5 runs at `high`, `xhigh` or `max` effort, set `max_tokens` with enough headroom for both its thinking and its tool calls.